**One of our engineers built their own plugin. How can I see who they've shared it with?**

Call `GET /v1/organizations/plugins/{plugin_id}/shares` in the Claude Enterprise Plugins API, using an Enterprise Admin API key with the `read:plugins` scope. It lists who the owner of a member-owned plugin has shared it with, ordered by `granted_at` descending, so the latest timestamps come first.

A share's target is one of three kinds:

- `organization`: every member
- `rbac_group`: a group
- `organization_member`: a named member

Filter by `target_type` to narrow the list to one kind, for example to find out whether the plugin has been shared with everyone.